The `amount` and `currency` keys make up `estimated_cost` in the Claude Code Analytics API. `amount` is an estimate for a single Claude model, given in cents USD, and `currency` is the currency code, which is always `USD`. Dividing the amount by 100 converts it to dollars. The object below, taken from an entry of a record's `model_breakdown` array, therefore represents $1.13:

```json
"estimated_cost": {
  "currency": "USD",
  "amount": 113
}
```